**Is `end_turn` a safe exit condition with async tools?**

*Reviewing a colleague's Claude agent. It breaks out on `end_turn`, which I've always considered correct. They recently added async tools. Anything to flag?*

Flag it. With async tools on the Messages API, a call answered with `status: "running"` stays open until its final `tool_result` is in `messages`. Claude may tell the user something and end its turn in the meantime, and the work isn't over when it does. A loop written as `while stop_reason == "tool_use"` has the same bug.

If any call is still running, the loop should wait for it and send the result in a new `user` message:

```json
{ "role": "user", "content": [
  { "type": "tool_result", "tool_use_id": "toolu_01", "content": "227 passed, 1 failed: test_login" }
] }
```